Rate limits count a Claude Fable 5.2 refusal that arrives before any output, with no exception by category. A refusal is a request declined by the model's safety classifiers, returned as HTTP 200 with `stop_reason: "refusal"`. Billing follows a separate rule: whether that pre-output refusal is charged depends on which refusal category it falls under.